A grant-writing assistant for nonprofits restored its secret store from an old backup, and one organization's stored renewal credential is gone. Earlier, the team had required that each organization be billed only through its own credential. What happens now?

In Linked billing, a beta feature of Claude Platform OAuth, that requirement means operator-only authentication is off: the operator service account can no longer bill a linked customer without the customer's access token. Access tokens last at most 1 hour and are renewed with a refresh token. With the refresh token lost, that nonprofit can't be billed until it links again.

The same dependence can affect every customer. Anything that stops refreshes, such as turning off **Offline access** or clearing the app's default workspace, makes each customer's requests fail as their access token expires.